A cloud engineer at an insurance software firm runs a Claude apps gateway on Amazon Bedrock. In older logs she found tiny model requests of a single token that no developer remembered sending. She wants to know what they were and whether her AWS permissions need attention after the update.

Those one-token model requests were how the gateway got token counts, which Claude Code uses for `/context` and for large file reads. Claude Code 2.1.295 (October 8, 2026) improved this: the gateway on Amazon Bedrock gets the counts from AWS's CountTokens API instead.

The new route has one requirement. She must grant this permission to use it:

```
bedrock:CountTokens
```

The change is specific to a Claude apps gateway on Amazon Bedrock.